# Code review: summarizing `inference_hooks_config_updated` in Python

This Python function summarizes activities from the Compliance API feed (`GET /v1/compliance/activities`) that record changes to Inference hooks, the feature that sends requests to an organization's endpoint for a verdict. `activity` is one parsed record, and `previous` is an earlier one.

```python
def summarize(activity, previous):
    return {
        "message": activity.get("deny_message") or "built-in default",
        "headers": activity.get("extra_header_names") or [],
        "moved": activity["webhook_url"] != previous["webhook_url"],
    }
```

**`message` merges two states.** `deny_message` is administrator-written text shown at the end of the error when the policy blocks a request. Null means the built-in default is in effect, while an empty string means the administrator configured an empty message and nothing is appended. The `or` treats both as the default. The function also ignores `deny_message_enabled`: the custom or default text is appended only when that flag is on.

**`headers` misreports null.** `extra_header_names` lists the custom HTTP headers attached to every Inference hooks request after the change. Null means the update did not change headers, which differs from having none. Only names are available, because header values are write-only and are not recorded.

**`moved` misses changes.** `webhook_url` shows scheme and host only. `webhook_url_changed` also catches a new port, path or query. It is null or absent on the record written when Inference hooks was turned on, which changes no address, and on activities recorded before the field was set on every save.

```python
def summarize(activity):
    text = activity.get("deny_message")
    enabled = activity.get("deny_message_enabled")
    if enabled is False or text == "":
        message = "nothing appended"
    elif enabled is None:
        message = "not reported"
    else:
        message = "built-in default" if text is None else text
    names = activity.get("extra_header_names")
    return {
        "message": message,
        "headers": "unchanged" if names is None else names,
        "moved": activity.get("webhook_url_changed"),
    }
```